A Claude federation rule enabled for a single workspace needs no workspace ID from the workload. The ID becomes required once the rule is enabled for two or more workspaces, or for all of them, even though the `org:admin` endpoints disregard the binding. With the Anthropic SDK, set `ANTHROPIC_WORKSPACE_ID`. With the `ant` CLI, the `--workspace-id` flag does not get into the token exchange, and the workspace travels only by way of a profile: set `ANTHROPIC_PROFILE` to the name of a federation profile that defines `workspace_id`.